On a Kubernetes cluster at a media company, the database password arrives as a mounted file. Diego, a DevOps contractor, tries to splice a reference to that file into the middle of the database connection string, and it isn't substituted.

In the Claude apps gateway's `gateway.yaml`, `${file:/path}` resolves at boot to the trimmed contents of the file at that absolute path. It suits Kubernetes Secret volume mounts, Vault Agent and SOPS. The restriction Diego hit is that the reference must be the field's entire value: unlike `${VAR}`, the environment variable form, it isn't expanded inside a longer string. For a database password, he should set `store.password` rather than embed it in `postgres_url`:

```yaml
store:
  password: ${file:/etc/secrets/pg-password}
```